`computer_20251124` and `computer_20250124` are the earlier versions of Claude's computer use tool for desktop control. An integration built on either can be migrated to the `computer_toolset_20260801` toolset, which needs no beta header. The beta headers listed for computer use are `computer-use-2025-11-24` and `computer-use-2025-01-24`. Model support limits the move: Claude Opus 4.7, Claude Opus 4.6, Claude Sonnet 4.6 and Claude Opus 4.5 work only with `computer_20251124`.